**Q: Our Ruby app has OpenTelemetry set up, but one background job calls Claude constantly and clutters the traces. Do I have to remove the whole tracer setup to silence it?**

No. The Anthropic Ruby SDK lets you switch tracing off for a single client. Pass `false` as the `open_telemetry:` option when you construct it:

```ruby
quiet_client = Anthropic::Client.new(open_telemetry: false)
```

Give that client to the background job. The same option takes a hash when you want to configure tracing, so a traced client and a quiet one can live side by side:

```ruby
client = Anthropic::Client.new(open_telemetry: {tracer_provider: OpenTelemetry.tracer_provider, traces: {content_mode: :content}})
quiet_client = Anthropic::Client.new(open_telemetry: false)
```